Default effort for Claude Fable 5.2 on the Claude API is `high`, and that default doubles as the recommended starting point. Effort is the setting that decides how much the model thinks, how many tool calls it makes, how long a turn runs, and how many tokens it spends. At `high`, the model delivers most of the capability gain that effort can provide. The two levels above it, `xhigh` and `max`, bring uneven gains that depend on the task. Before moving in either direction, compare the levels on your own evals.